**Rate limited on low traffic after adding per-customer schemas**

*Our request volume is small, but since each customer got a custom JSON output schema we see 429s from the Claude API before any generation. What limit is this?*

Check the error code. A 429 `rate_limit_error` carrying `schema_compilation_rate_limit_exceeded` means your organization has used up its share of compile time. Structured outputs compile a JSON output schema before Claude runs, and sending many different schemas is one way to spend that share. Once it's gone, even a schema compiled earlier can receive this error.

Retry later, or send fewer different schemas, for example by having customers share a few. On Claude Models on Google Cloud (Google managed) and Amazon Bedrock, this case comes back as a 529 error. Some limits differ on Claude 5.5 and earlier models.